Pricing for the Claude Files API depends on whether a file is used in a message. Uploading a file, listing stored files and deleting a file are all free operations. A charge arises when a Messages API request references a file through its `file_id` (the ID assigned at upload): the file content used in that message is billed as input tokens.